AI Fluency for pK-12 Train the Trainer is a Claude Academy course that builds on another course, AI Fluency for pK–12 Educators. It adapts that work into a train-the-trainer format, meaning its audience is educators who will go on to facilitate AI fluency learning for other educators.